A pushed authorization request (PAR) is one of two ways to deliver authorization parameters in signing in with Claude, which is in beta. The app puts the parameters in the body of a request to `https://auth.claude.com/v1/oauth/par`, receives a `request_uri`, and places that value in the authorization URL. The alternative is a standard authorization request, where the parameters sit in the query string. The authorization endpoint is `https://auth.claude.com/oauth/authorize`.